One particular connector vanished for a genomics group, while the others stayed. Henrik, who handles research IT, suspects that a fellow administrator switched off that single item in the standalone Claude Science desktop app.

The Claude API's `GET /v1/compliance/activities` lets him verify this. Within `ClaudeOrganizationSettingsUpdated` activities, two `updates` types track per-connector choices: `claude_science_featured_connectors_enabled_list_changed` for featured connectors individually turned on for members, and `claude_science_featured_connectors_disabled_list_changed` for those individually turned off. In this example the id is a placeholder:

```json
{
  "type": "claude_science_featured_connectors_disabled_list_changed",
  "current_value": ["<connector id>"],
  "previous_value": []
}
```

Both `current_value` (after the change) and `previous_value` (before it) are optional arrays of connector id strings. Null and an empty list mean the same thing, none, so Henrik can treat them alike when he compares the two lists.